Claude Meetings (beta) has its own page in organization settings on Claude Enterprise plans. The permission required for it is Owner access (Manage), a beta custom role permission that grants all the admin permissions of an Owner and is turned on from the Permissions tab of the role editor. The built-in Admin role can't open the Claude Meetings page.